Survey replies from conference attendees need a quick sentiment label, and a volunteer wants a short Python script that gets the word back with no reasoning step ahead of it.

The Messages API does this through the `thinking` argument. With the Anthropic Python SDK and Claude Sonnet 5.5, the value is `"between_tools"`, and a request with no tools returns only text:

```python
client = anthropic.Anthropic()

prompt = "Label this reply positive or negative. Label only: The keynote ran far too long."

response = client.messages.create(
    model="claude-sonnet-5-5",
    max_tokens=1024,
    thinking={"type": "between_tools"},
    messages=[{"role": "user", "content": prompt}],
)

for block in response.content:
    if block.type == "text":
        print(block.text)
```

The loop walks through the response's content blocks and prints the text ones. To run the script on Claude Haiku 5.5, change two arguments together: `model="claude-haiku-5-5"` and `thinking={"type": "disabled"}`. Both models accept their value only at `high` effort or lower.